**Q: I'm new to the IT services world and hadn't heard of HCLTech until it came up alongside Claude. How big a company is it?**

According to Anthropic's partnership announcement of October 21, 2026, HCLTech is a global technology company with more than 230,000 people in 60 countries. That announcement was the one in which HCLTech became a Global Premier Partner, the top tier of the Claude Partner Network. In it, HCLTech's CEO and Managing Director, C Vijayakumar, presented the company as combining the scale of a global systems integrator with the product depth of an independent software vendor. The headcount and country figures are the ones Anthropic gave on that date.